**Model access and managed settings in the Claude apps gateway**

The Claude apps gateway, a self-hosted service in front of a model provider, ties two controls to groups in the organization's identity provider (IdP). Model access is enforced server-side, by the gateway itself: a request for a model the group's policy doesn't grant returns 400. Managed settings work differently. The gateway delivers them per IdP group, and the Claude Code CLI on the developer's machine applies them at the managed settings tier.